**`MCPClient::new` in the Rust MCP client**

`MCPClient::new` is the constructor of the client struct in `mcp-client-rust`, the Model Context Protocol (MCP) tutorial client for Rust. It builds a `reqwest::Client` with `REQUEST_TIMEOUT`, a constant of 120 seconds that applies to each Messages API request. Everything else starts blank: there is no session, the tool list is empty, and no output schemas are compiled.

```rust
fn new() -> Result<Self> {
    Ok(MCPClient {
        http: reqwest::Client::builder()
            .timeout(REQUEST_TIMEOUT)
            .build()
            .context("Failed to build HTTP client")?,
        session: None,
        tools: Vec::new(),
        output_schemas: HashMap::new(),
    })
}
```